**Authentication failures in Claude Code despite an active subscription**

A subscriber whose Claude plan is active can still hit authentication failures in Claude Code. One cause is an approved key in `ANTHROPIC_API_KEY` that belongs to a disabled or expired organization, since an approved key is chosen over the subscription. The `/status` command helps diagnose this by showing the method in use and, where a login and a key coexist, flagging the unused one. To get back on the subscription, run `unset ANTHROPIC_API_KEY` in the shell.